Operator-only authentication, while on, lets a Linked billing app bill linked customers as its operator service account. Turn it off and only customers' own access tokens can bill. That change cuts off one group: customers who approved only the deprecated `org:billing_attribution` scope, since they have no token of their own. Linked billing is a beta feature of Claude Platform OAuth. These customers get their own tokens by approving again for `billing:attribution offline_access`, once the app has those scopes and a default workspace.